In `audit-xls`, a skill from the earnings-reviewer plugin in Anthropic's anthropics/financial-services repository, formula-level checks run at every scope: selection, sheet and model. They look for the errors `#REF!`, `#VALUE!`, `#N/A`, `#DIV/0!` and `#NAME?`, for formulas that break the pattern of their neighbors in a row or column, and for off-by-one `SUM` or `AVERAGE` ranges that miss the first or last row. They also catch hardcodes inside formulas, such as this one, where `1.05` should be a cell reference:

```
=A1*1.05
```